**What does the Salesflare plugin in the Claude marketplace do?**

Salesflare is a CRM, a system for keeping track of customers and sales, and the Salesflare plugin connects Claude to your own Salesflare CRM. Once connected, you can find, summarize and update sales data from inside Claude without switching tools. Its marketplace listing describes it in one line as "Manage and explore your CRM in Claude." You might ask Claude to find an account, summarize what the CRM holds on it and then update the record, all in the same conversation and without opening Salesflare separately.